**Q: How big should a skill file be, and where does all the supporting material go? Curious what Warp recommends.**

A: Small, according to the Warp team's tips for self-improving agent skills. A skill is a file-based encoding of knowledge that an agent looks up while working, and Warp's view is that a good one isn't large. The team recommends progressive disclosure, in which the skill file references resource files and scripts rather than dumping everything into context at once. Scripts can be bundled with the skill too, which avoids writing fresh code on every run. The skill that improves Warp's issue triage agent, for instance, comes with a Python script that pulls recent issues carrying feedback.